Tomás manages security for a hospital network's in-house software team. A colleague told him that getting Anthropic's Claude Mythos to look at code would mean first gaining access through a special program, and he wants to know whether that step stands between him and the scanner he is evaluating.

For Claude Security, that step is not needed. Anthropic's October 21, 2026 announcement states that Claude Security, its product for finding vulnerabilities in repositories, is powered by Anthropic's full family of models, including Claude Mythos, with no Cyber Verification Program access required. What Tomás does need is Claude Enterprise: the latest version of Claude Security is available in public beta for Claude Enterprise customers, and an admin enables it in the admin console and sets who can access it.